Testing an MCP tunnel on Claude Platform (research preview) takes a private server with a tool for Claude to call. The quickstart supplies a short Python program whose single tool returns a greeting and which binds `0.0.0.0` on port 9000:

```python
from mcp.server import MCPServer

mcp = MCPServer("hello-server")

@mcp.tool()
def hello(name: str = "world") -> str:
    """Say hello to someone."""
    return f"Hello, {name}!"

if __name__ == "__main__":
    mcp.run(transport="streamable-http", host="0.0.0.0", port=9000, stateless_http=True)
```

The class is `MCPServer`, imported from `mcp.server`, and the program is saved as `hello_server.py`.